**Q: Which IDs and environment variables does the Anthropic Python client want for Azure workload identity federation?**

Build a `WorkloadIdentityCredentials` object and pass it as `credentials`. Below, `fetch_entra_token` stands for your own function that returns the managed identity's Microsoft Entra token. Pass it without parentheses, because the SDK calls it again for each refresh.

```python
import os

import anthropic
from anthropic import WorkloadIdentityCredentials

client = anthropic.Anthropic(
    credentials=WorkloadIdentityCredentials(
        identity_token_provider=fetch_entra_token,
        federation_rule_id=os.environ["ANTHROPIC_FEDERATION_RULE_ID"],
        organization_id=os.environ["ANTHROPIC_ORGANIZATION_ID"],
        service_account_id=os.environ["ANTHROPIC_SERVICE_ACCOUNT_ID"],
        workspace_id=os.environ.get("ANTHROPIC_WORKSPACE_ID"),
    ),
)

message = client.messages.create(
    model="claude-opus-5-6",
    max_tokens=1024,
    messages=[{"role": "user", "content": "Summarize today's queue"}],
)
```

The federation rule, organization and service account IDs are read with `os.environ[...]`. Only the workspace ID goes through `os.environ.get`.